Dmitri maintains three Model Context Protocol (MCP) servers: one that he builds locally, one hosted at a URL, and one that his team keeps in a shared JSON file. He would like one command-line tool to test all of them.

The MCP Inspector CLI accepts a server in three ways: a positional command for stdio, where everything positional is the command to spawn; a `--server-url` for HTTP/SSE; or a named server from a catalog or config file.

```bash
# stdio
mcp-inspector --cli node build/index.js --method tools/list

# HTTP
mcp-inspector --cli https://api.example.com/mcp --transport http --method tools/list

# From a file
mcp-inspector --cli --config ./mcp.json --server myserver --method tools/list
```

The HTTP example passes the URL with `--transport http`. In the last line, `--config` points to the file and `--server` picks the entry by name.